`session.thread_status_*` events mirror the `session.status_*` events of Claude Managed Agents (beta), one for one:

```
session.status_running       session.thread_status_running
session.status_idle          session.thread_status_idle
session.status_rescheduled   session.thread_status_rescheduled
session.status_terminated    session.thread_status_terminated
```

The left column describes the session and the right column describes a session thread. Both idle events include a `stop_reason`. Both rescheduled events mean that a transient error occurred and an automatic retry is under way.